Tidying up from inside a `limited` cloud sandbox is not what the Claude API errors in the Claude Managed Agents beta target, under one condition. Code can delete an environment or session, archive an agent, session, environment or deployment, read or delete session resources, and archive or delete a vault or vault credential. Vault removal makes credentials unusable and the replacement can fail from the sandbox, so handle replacements from your own machine, CI or servers. The condition is a key from the session's organization.